**What has to exist before my Ruby script can start a Claude Managed Agents session? I'm drawing up a provisioning checklist.**

Your checklist needs two resources: an agent and an environment. The agent comes from `client.beta.agents.create` and carries the model, system prompt and tools. The environment comes from `client.beta.environments.create`. Creating the agent is the required first step, since a session needs an agent that already exists. Once you hold both IDs, the session call ties them together:

```ruby
session = client.beta.sessions.create(
  agent: agent.id,
  environment_id: environment.id
)
```

Here `agent` and `environment` are the objects that the two create calls returned. Agents are persistent, so save the agent ID and reuse it for later sessions. All three calls live under the `client.beta` namespace of the `anthropic` gem.